Regulars at a board-game café keep retelling the recommendation agent which games they already own. The developer has created a memory store in Claude Managed Agents, a beta feature that keeps text documents across sessions, and now needs each new session to use it.

With the Python SDK, the store goes in `resources` when the session is created:

```python
session = client.beta.sessions.create(
    agent=agent.id,
    environment_id=environment.id,
    resources=[
        {
            "type": "memory_store",
            "memory_store_id": store.id,
            "access": "read_write",
            "instructions": "User preferences and project context. Check before starting any task.",
        }
    ],
)
```

Here `memory_store_id` is the store's `memstore_...` ID. `access` is written out although `read_write` is the default, and `instructions` is optional guidance for this session. Session endpoints use the `managed-agents-2026-04-01` beta header, and the agent toolset must be enabled on the agent. Since customers type freely, a prompt injection could write into a `read_write` store; use `read_only` for any store the agent needn't modify.